# Troubleshooting server-executed tools on the Claude API

Server-executed tools are `web_search`, `web_fetch`, `code_execution` and `tool_search`. Anthropic runs their code once you enable them in a request.

## "I see `server_tool_use` blocks and don't know what result to send"

Send none for them. An application never constructs a `tool_result` block for a server tool. When a turn calls only server tools, a loop on Anthropic's side normally runs the operation and feeds the output to the model before the response reaches you. The `server_tool_use` blocks show what ran and what came back. In this common case your part is to enable the tool and read the final answer.

## "The response arrived, but the work looks unfinished"

Server execution isn't always complete when the response comes back. There are two main exceptions, and `stop_reason` tells them apart.

**`stop_reason` is `"pause_turn"`.** The server-side loop has an iteration limit, and the model was still iterating when it reached the cap. A pause is the most frequent reason for that loop to stop before completing. Re-send the conversation, including the paused response, so that the model continues where it left off.

**`stop_reason` is `"tool_use"` and a `server_tool_use` block has no result block.** Claude called a server tool and a client tool (one that your application runs) in the same group of parallel tool calls. Control returned to you before the server tool ran. Execute the client tool and return its `tool_result`. The API runs the server tool after it receives the client tool results, so you still write no result for the server tool yourself.